**`read:plugins` and `read:claude_tag` don't gate plugin additions**

`read:claude_tag` lets an Enterprise Admin API key read the plugins of a Claude Tag Bundle, and `read:plugins` lets it find the organization's plugin IDs. Neither is required for adding a plugin to a Bundle, which loads its plugins into Claude's sessions in Slack. A key missing one or both read scopes can still add a plugin if it has `write:claude_tag`, so limit who holds it all the same. These scopes apply to the Claude Tag API, which is in beta for Claude Enterprise organizations only.